Async tools on Claude Platform are documented separately from the tool use overview, in the same folder, `https://platform.claude.com/docs/en/agents-and-tools/tool-use/`. Those pages introduce async tools and cover making tool calls async, the async tool loop, handling async tool output safely, managing async tool calls, using async tools with other features, and async tool errors. The basics of Claude API tool use are on the overview page instead: the tool definition schema, the `tool_choice` options and the handling of tool results.